How much work is it to leave the legacy Python-only version of Claude's code execution tool? On the request side, it is a single edit. On the response side, it depends on the application: code that parses responses programmatically needs a review, because the API sends different result block types after the upgrade. The request edit replaces `"type": "code_execution_20250522"` with `"type": "code_execution_20250825"` in the tool definition.

```python
tools=[{"type": "code_execution_20250825", "name": "code_execution"}]
```